**I do a lot of interview coordination. Does the Ashby plugin for Claude have anything for pulling up interviews and feedback, or is it just candidate profiles?**

It goes beyond profiles. Seven of the plugin's retrieval tools, as named on its Claude marketplace listing, cover candidates, interviews and pipelines. Three have interviews in the name: `get_interview_plan`, `get_interview_details` and `get_upcoming_interviews`. For feedback there is `get_submitted_feedback`, and for outstanding work there is `get_pending_tasks`. The remaining two are `get_candidate` and `get_job_pipeline`. These seven are part of the 16 tools listed for the Ashby plugin, and the listing says every request respects your existing Ashby permissions.